"Why should I define success now, when nothing is built?" asks a risk officer invited to an early design meeting about a loan-review agent. He expects to judge the agent at the end, once there is something to see.

Anthropic's forward deployed engineering (FDE) playbook for taking agents to production gives the reason. Acceptance criteria, the bar an agent must meet, are agreed in Phase 2 (Discover and design), and evidence against them is gathered in Phase 3. The payoff comes at go-live sign-off in Phase 4. When the right stakeholders agreed the criteria early, "The approvers are confirming a bar they set with evidence they asked for."

For the risk officer, attending now means his final approval checks results against terms he helped write. The playbook says the go-live decision should by then be close to mechanical.